**Pairing session: a clean agent that still gets a 400**

Two engineers were debugging a Claude Managed Agents (beta) coordinator, an agent that delegates to the other agents in its roster and can also start dynamic workflow runs.

**Mira:** Creating a session returns a 400, but yesterday's sessions are still working.

**Tom:** That pattern fits the `ant__` rule. If an agent has a custom tool whose name begins with `ant__`, new sessions are refused and existing ones carry on.

**Mira:** The coordinator has no tool like that, and our overrides don't add one.

**Tom:** The check runs on the session's agent after overrides, but it doesn't stop there. It also covers every agent in the roster and every agent in `workflows.predefined_agents`, the list of existing agents that a run's threads may use.

**Mira:** Found it. The invoice parser in that list has `ant__lookup`. I tried editing its system prompt last week and the update was rejected.

**Tom:** Same cause. An agent with such a tool accepts only an update that sends `tools` with no `ant__` name in it. Send `tools` with the tool renamed or dropped.

**Mira:** While I'm there, should I turn workflows on for the parser too?

**Tom:** Not if the coordinator is going to keep listing it. Once an agent has `multiagent` set, whichever type, another agent can't put it in a roster or in `workflows.predefined_agents`. As a listed agent it runs with its own configuration anyway, just as a roster agent does.

**Mira:** And if I toggle workflows on the coordinator afterward, do yesterday's sessions follow?

**Tom:** No. Each one copied that setting when it was created, so only sessions created after the change get the new value.